Someone pastes the identifier `rvc_01Hq3Zt8KpWv5NcR2yLbXs7D` into the team chat at a museum audio-guide company and asks which workspace it concerns and whether it is still open. The developer on duty doesn't want to scroll a whole list to find out.

That value is the `id` of a Safety Case, and the Safety Cases API (beta, part of the Compliance API) reads a single one with `GET /v1/compliance/review/cases/{case_id}`. A Safety Case object has `type` set to `compliance_review_case`, plus `id`, `organization_id`, `created_at`, and `updated_at`. The `workspace_id` field answers the first question, and `status`, such as `{"type": "open"}`, answers the second. The `policy_categories` field lists values such as `["cyber"]`, and `enforcement_action` can be `null`. Each entry in `transcripts` describes a flagged message with an `item_id` and a `user_profile_id`.